**What a Claude plugin can bundle**

A Claude plugin can bundle MCP (Model Context Protocol) servers of either kind: remote servers, local servers, or both together. The kind of server matters for availability. A remote MCP server referenced by a plugin becomes available everywhere once the plugin is added, and a local MCP server referenced by a plugin works in Cowork and Claude Code but not in chat.